**Q: Hi! We read about Claude pacing itself against a token countdown and loved the idea. Our agents run on Claude Managed Agents. How do we switch it on?**

That countdown is the task budgets feature (beta), and Claude Managed Agents doesn't offer it. Task budgets are a Messages API feature, set in `output_config.task_budget` with the `task-budgets-2026-03-13` beta header on select models.

On Managed Agents, the feature for capping spend is session budgets. Watch the units if you port a number across: a task budget's `total` counts tokens, whereas a Managed Agents budget amount is in cents, so "500" means $5.

If the advisory token countdown is what you need, the agentic loop has to run on the Messages API with a supported model such as Claude Opus 5.6.